**To save calls, I plan to recheck Enterprise Frontier Safeguards status only for profiles whose `updated_at` moved. Any catch?**

That filter can miss changes. On Claude Platform, a change in a customer's Enterprise Frontier Safeguards (EFS) status doesn't always touch the user profile's `updated_at` timestamp. The same applies under its other spellings, `updatedAt` in Java and PHP and `UpdatedAt` in C# and Go.

An unchanged timestamp therefore can't tell you that a customer is safe to skip. Read `programs.efs` by retrieving the profile with `GET /v1/user_profiles/{id}`. Better triggers are the `user_profile.program_status_updated` webhook event and a scheduled check for the changes that send no event.